**My coding agent shouldn't see its deploy tool until tests pass. How do I keep it out of sight at first?**

Mark it `defer_loading: true` in the Messages API `tools` array, then surface it later with mid-conversation tool changes (beta, header required, on models such as `claude-opus-5-6`). Without that flag, every declared tool is offered from the first turn.

```json
{
  "name": "deploy",
  "description": "Deploy the current build.",
  "input_schema": {"type": "object", "properties": {}},
  "defer_loading": true
}
```

Once the tests are green, append:

```json
{
  "role": "system",
  "content": [
    {"type": "tool_addition", "tool": {"type": "tool_reference", "name": "deploy"}}
  ]
}
```

The tool stays withheld until that block appears. If you later take `deploy` away with `tool_removal`, another `tool_addition` offers it again. Send `inline-tools-2026-09-15` where your platform accepts it, otherwise `mid-conversation-tool-changes-2026-07-01`.